# How to Get /ship Working with a Self-Hosted GitLab or Bitbucket Server

Claude Code's `/ship` command opens a merge request or pull request, reviews your change, and then follows up on it in a watch, Claude's ongoing work on the request from your session. On your company's own GitLab or Bitbucket server, problems can come from Claude Code not being able to use the server's web API yet. Work through these steps.

1. **Handle sign-in messages.** A message that starts `Sign in to GitLab so` or `git gave Claude Code no sign-in for` is about signing in. Follow any steps that it lists. These messages apply to GitLab, Bitbucket, and Azure DevOps.

2. **Set up the server.** If you see `gh can't read a pull request from this checkout` or `Claude can't see checks or comments on`, Claude Code may not be able to use the web API yet. Set up the server from a terminal.

3. **Trust the company certificate.** The words `because it doesn't trust the server's certificate` appear when, for example, your company's own certificate authority (CA) signed the server's certificate. Point `NODE_EXTRA_CA_CERTS` at the CA file, then restart Claude Code.

4. **Check for a silent skip.** Sometimes `/ship` goes to the review, commits nothing, and prints no `/ship didn't commit or push` message. In that case, push the branch yourself. On a self-hosted server, the cause can be an unusable web API, or an answer of **No** or **Not now** to the question about your server. Other causes on GitLab, Bitbucket, or Azure DevOps include a Claude Code version before v2.1.348, a new branch in a clone with more than one remote or with network settings that block the host, and a session with a limited watch, such as one that uses a Claude API key or Amazon Bedrock.